Yuki works on a platform team at a streaming startup. Her repository is full of manifests and Helm charts, and today some pods will not stay up. She asks which connection would suit Claude Code for work on the cluster.

The answer in the claude-automation-recommender skill's MCP reference is Kubernetes MCP, listed as best for Kubernetes cluster management. The skill is part of the claude-code-setup plugin in anthropics/claude-plugins-official, and MCP (Model Context Protocol) servers extend Claude by connecting it to external tools and services.

Three conditions lead the reference to recommend this server. K8s manifests are the first, with deploying and scaling pods as the example. Helm charts are the second, for package management. Cluster debugging is the third, covering pod logs and status. Yuki's repository shows the first two, and her failing pods are the third.